**Code review: a Python handler for the Claude memory tool**

The memory tool (`memory_20250818`, described as beta in the May 22, 2025 Claude Cookbook tutorial for Claude Sonnet 4.6) gives Claude files that persist between conversations. It runs on the client side, so Claude only requests operations and application code such as this draft performs them:

```python
def handle_memory_call(call):
    if call["command"] == "view":
        with open(call["path"]) as f:
            return f.read()
    if call["command"] == "create":
        with open(call["path"], "w") as f:
            f.write(call["file_text"])
        return "created"
```

**Blocking: paths are used unchecked.** The handler opens whatever `path` arrives. An application must always validate paths to prevent directory traversal attacks.

**Blocking: four commands are missing.** The tool defines six. Besides `view` and `create`, Claude can send `str_replace` (`path`, `old_str`, `new_str`), `insert` (`path`, `insert_line`, `insert_text`), `delete` (`path`, for a file or a directory) and `rename` (`old_path`, `new_path`). The `view` branch also handles only files, although the command shows directory contents too.

**Blocking: nothing guards against memory poisoning.** Stored files are read back into Claude's context, which makes them a route for prompt injection. Filter dangerous patterns out of text before storing it, give each user or project its own memory, log and scan every memory operation, and instruct Claude to ignore instructions that it finds in memory.

**Follow-up: there is no policy on contents.** Memory should hold task-relevant patterns, not conversation history, in a clear directory structure with descriptive file names. Passwords, API keys and PII do not belong there. Schedule periodic review and cleanup so that memory neither grows unbounded nor collects everything indiscriminately.